**The `scope` parameter in a lazy-authentication challenge**

`scope` is an optional parameter of the `WWW-Authenticate` header that a lazy-authentication MCP server sends with its `401`. It names the minimum scopes the protected tools need, for example `scope="orders:read"`, and tells Claude which scopes to request during authorization. When it is omitted, Claude requests every scope that the server's protected resource metadata advertises in `scopes_supported`, plus `offline_access` if the authorization server metadata lists it. The result can be an over-broad consent prompt.